For a connection in Claude Platform OAuth (beta), meaning a recorded link to your app, `auth.claude.com` returns an access token. With `offline_access`, it returns a refresh token as well, so `offline_access` is the value to associate with getting a refresh token. The access token and that refresh token together are what Claude Platform OAuth calls the connection's OAuth tokens.